`title` gives a Claude Managed Agents session a human-readable name, a string that appears in logs and dashboards. Its companion `metadata` is an object of key-value pairs chosen by the user, with at most 8 keys. Neither is required at creation. This TypeScript call sets both, with an example key of the caller's own choosing:

```ts
const session = await client.beta.sessions.create({
  agent: agent.id,
  environment_id: environmentId,
  title: "Hello World Session",
  metadata: { project: "demo" },
});
```